# How to prepare AWS for Claude Code GitLab CI/CD on Amazon Bedrock

This procedure lets GitLab CI jobs that run Claude Code (the GitLab CI/CD integration is in beta) assume an IAM role through OIDC. No static AWS keys are involved.

**In AWS**

1. Turn on Amazon Bedrock and request access to the Claude models you plan to use.
2. If GitLab has no IAM OIDC provider yet, create one. Note its audience value, because the job needs it.
3. Create an IAM role that the GitLab OIDC provider is trusted to assume, and restrict it to your project and protected refs.
4. Attach least-privilege permissions for the Amazon Bedrock invoke APIs.

**In GitLab**

5. Add the two required CI/CD variables. `AWS_ROLE_TO_ASSUME` is the ARN of the IAM role from step 3. `AWS_REGION` is the Amazon Bedrock region, for example `us-west-2`.
6. Declare an OIDC token in the job definition in `.gitlab-ci.yml`:

```yaml
id_tokens:
  GITLAB_OIDC_TOKEN:
    aud: https://gitlab.example.com
```

GitLab mints the token from this block and makes it available to the job as `GITLAB_OIDC_TOKEN`. Replace the `aud` value with the audience configured on the IAM OIDC identity provider, which might be your GitLab instance URL. At runtime the job exchanges this token for temporary AWS credentials.

**Selecting a model**

Amazon Bedrock model IDs carry a region-specific prefix, as in `us.anthropic.claude-sonnet-4-6`. Supply the model you want through the job configuration or the prompt, provided that your workflow supports it.